**Flashcards: Access Transparency by surface**

Access Transparency is available to eligible Claude customers. A surface is "covered" when human access by Anthropic personnel to its content produces `anthropic_access` events on the Compliance API Activity Feed.

**Front:** Under what condition is Claude Code covered, and why?
**Back:** When it is using an API key. Its API traffic is then covered as Claude API traffic.

**Front:** Which AWS route to Claude produces events?
**Back:** Claude Platform on AWS. Amazon Bedrock does not.

**Front:** Compliance API or AWS CloudTrail: where do the Claude Platform on AWS events appear?
**Back:** In the Compliance API.

**Front:** A Bedrock customer asks what to consult for access visibility.
**Back:** That platform's own transparency controls, because Bedrock is partner-operated.

**Front:** Two Google Cloud offerings differ by a parenthetical. Which is covered?
**Back:** Claude Models on Google Cloud (Anthropic managed). The Google managed offering is partner-operated and is not covered.

**Front:** What credentials read the events for the Anthropic managed Google Cloud offering?
**Back:** Google Cloud credentials, used to read the Compliance API.

**Front:** Microsoft Foundry?
**Back:** Access Transparency is not available there.

**Front:** An engineer tests a prompt in the Claude Console Playground. Would a later human view generate an event?
**Back:** No. The Playground is not a covered surface.

**Front:** Name two business offerings that are not covered.
**Back:** Claude for Enterprise (claude.ai seats) and Claude for Work.

**Front:** Which plans are ineligible as consumer plans?
**Back:** Claude Free, Pro, Max and Ultra.